**Reading a Google Cloud project's keys and buckets for Claude**

To see which encryption keys and storage buckets a Google Cloud project has set for Claude on Google Cloud's Agent Platform, and what status each region reports, send `GET /v1/organizations/providers/google/projects/{project_number}/data_controls` to the Claude API. One condition comes first: your organization needs to have proved ownership of that project. The operation is in beta, needs `google-managed-data-controls-2026-09-01` in the `anthropic-beta` header, and is named Get Google-Managed Project Data Controls.